A new analyst named Tomás opens Claude Desktop on his work laptop and signs in twice: once to a Claude account and once to the cloud provider his company uses to run the model. He asks the help desk whether the two logins are linked and why he needs both.

His company manages Claude Desktop with the Enterprise Admin Console, and in that setup the two sign-ins do separate jobs. Users are provisioned a Claude account only so they can sign in and receive the settings their administrators saved. The provider sign-in is for the inference provider, which receives prompts and returns responses.

The credentials don't cross over in either direction. The app never sends Claude account credentials or tokens to the inference provider, and Anthropic doesn't hold the tokens from users' sign-ins to that provider.